Real-time help for developers and background work on bugs share one foundation at Sentry: the same Claude Managed Agents infrastructure carries both. The background work targets the most actionable bugs, determining their root causes and fixing them. The agent responsible for both modes is Seer, the AI debugging agent that Sentry offers with its software monitoring platform.